Keep computer awake is a setting in the Claude desktop app's Settings that stops the computer from idle-sleeping while the app is open. The display can still turn off, and closing the laptop lid still puts the computer to sleep. The setting matters for long tasks. A task keeps going after the window is closed, and it can be checked on or its questions answered from the web or the mobile app. When it works in a folder, an app, or the browser on the computer, though, that computer must stay on and awake with the desktop app open.